While Claude Opus 5.6 or Claude Sonnet 5.6 is still inside a thinking block, an application waiting on the Claude API for a summary of that thinking has no summary text to show yet. The text is delivered once the block has finished, not before. This is how both models treat the thinking option `display: "summarized"`, so a progress panel built on it fills in at the end of each block.